A budget-forecasting assistant on Claude Mythos 5.1 lets analysts correct a figure in an old message. The developer accepted this because an edit had only ever meant a missed prompt cache. On models with preserved thinking, the price is higher. The prefix check works much like prompt caching, in that it looks at the content before a given point, but a change makes the thinking after that point invalid instead of only missing the cache.

The damage has clear limits. Thinking blocks that already follow the corrected message become invalid. Blocks located before it remain valid, and so does any thinking Claude Mythos 5.1 generates afterward. Since a failed check on this model returns a 400 error by default, the assistant should leave the old message alone and append the corrected figure as a new message at the end.